A tutoring company is about to move its homework-help agent to a new server release. Months earlier, a developer had customized the Docker Compose file to pass in an extra variable and a key file. He assumes those tweaks will carry over to the new version.

They won't. An upgrade of self-hosted Claude Managed Agents replaces `docker-compose.yml`, so hand edits in the old copy are absent from the new one.

Two places in that file hold his changes. The `environment:` list of the `cma-server` service names the variables that the server container receives, and the `x-server-mounts` list makes credential files available inside the container. He repeats his additions to both lists in the new release's `docker-compose.yml`, and he does so before starting the new release's stack.